**Allowlist for the Claude Code `terminalSequence` field**

`terminalSequence`, the hook JSON field whose value Claude Code writes to the terminal, accepts a string of one or more allowlisted escape sequences, terminated with BEL or ST:

* OSC `0`, `1`, `2`: window and icon titles
* OSC `9`: iTerm2, ConEmu, Windows Terminal, and WezTerm notifications, including `9;4` taskbar progress
* OSC `99`: Kitty notifications
* OSC `777`: urxvt, Ghostty, and Warp notifications
* Bare BEL

Anything else is rejected and the field is ignored. That includes CSI cursor and color sequences, OSC palette sequences, OSC 8 hyperlinks, OSC 52 clipboard writes, and OSC 1337.